A smart home controller on Claude Haiku 4.5 adjusts thermostats through function calls whose arguments must fit an exact shape. The developer is writing handlers for malformed calls and for calls that arrive gradually.

Strict tool use fits this need: a tool is marked `strict: true` and uses the same grammar pipeline as structured outputs. Two parts of the Strict tool use guidance, "When a call doesn't match" and "Streaming strict tool calls", describe only models later than Claude 5.5. Claude Haiku 4.5 is an earlier model, as are Claude Mythos Preview and all versions numbered 5.5 or lower, so the handlers shouldn't be modeled on those parts.

The warning there about when to run tool calls is different, because it applies to all models. The controller should follow it, changing a thermostat only when `stop_reason` is `tool_use`.